**Pairing session: finishing a Docker Compose restore of self-hosted Claude Managed Agents**

Two engineers sit in the old release's Compose directory. Only the `postgres` service is running, and the backup, taken on 0.20.0, is loaded into a database with the `_restored` suffix.

**Ines:** Do we repoint the server at the restored database?

**Tomas:** We rename instead. The live one gets `_upgraded` and stays on disk, then the restored one takes the original name, so the connection settings still match. After that, `ANALYZE` rebuilds the planner statistics.

```bash
docker compose exec -T postgres sh -c 'psql -U "$POSTGRES_USER" -d postgres \
    -c "ALTER DATABASE $POSTGRES_DB RENAME TO ${POSTGRES_DB}_upgraded" \
    -c "ALTER DATABASE ${POSTGRES_DB}_restored RENAME TO $POSTGRES_DB"'
docker compose exec -T postgres sh -c 'psql -U "$POSTGRES_USER" -d "$POSTGRES_DB" -c ANALYZE'
```

**Ines:** We replaced the key that signs workers' tokens after this backup. Which key is in there now?

**Tomas:** The earlier one. Delete it, and the server generates a new key on startup. Had we never replaced it, we would skip this.

```bash
echo "DELETE FROM store_config WHERE key = 'worker_token_key';" \
  | docker compose exec -T postgres sh -c 'psql -U "$POSTGRES_USER" -d "$POSTGRES_DB"'
```

**Ines:** And the scheduled deployments?

**Tomas:** Backups from 0.20.0 or later need them paused before a server starts. Same directory, and keep the IDs that it prints.

```bash
docker compose exec -T postgres sh -c 'psql -U "$POSTGRES_USER" -d "$POSTGRES_DB" \
    -c "UPDATE deployments SET paused = TRUE, next_run_at = NULL WHERE archived_at IS NULL AND NOT paused RETURNING id"'
```

**Ines:** Our other site runs on Kubernetes.

**Tomas:** There you connect to `<database>` as `<role>`, the names in the connection string, and run the `DELETE` and the `UPDATE` as plain SQL.